Two Claude Code commands show data from local files that the age-based retention sweep leaves untouched. The changelog that appears with `/release-notes` comes from a cached copy, updated in the background, at `cache/changelog.md` under `~/.claude/`. The token and cost totals reported by `/usage` are aggregated in `stats-cache.json` in the same `~/.claude/` directory. Each one stays on disk until you remove it yourself.